# Annotated listing: four ways to read Claude's output in Ruby

How output is read in the Anthropic Ruby SDK depends on which method produced it. The listing shares one client and one prompt across four patterns.

```ruby
anthropic = Anthropic::Client.new
prompt = [{role: "user", content: "What's 15 * 7?"}]
opus = Anthropic::Model::CLAUDE_OPUS_5_6

# (1)
message = anthropic.messages.create(max_tokens: 1024, messages: prompt, model: opus)
message.content.each { |block| puts block.text if block.type == :text }

# (2)
stream = anthropic.messages.stream(max_tokens: 1024, messages: prompt, model: opus)
stream.each { |item| puts(item.type) }

# (3)
stream = anthropic.messages.stream(max_tokens: 1024, messages: prompt, model: opus)
stream.text.each { |text| print(text) }

# (4)
class SumInput < Anthropic::BaseModel
  required :lhs, Float
  required :rhs, Float
end

class Multiply < Anthropic::BaseTool
  input_schema SumInput

  def call(expr)
    expr.lhs * expr.rhs
  end
end

anthropic.beta.messages.tool_runner(
  model: opus, max_tokens: 1024, messages: prompt, tools: [Multiply.new]
).each_message { |msg| puts msg.content }
```

**(1) Blocks.** `messages.create` returns a message whose `content` is a list of blocks. The code checks each block's `type` against the symbol `:text` and only then reads `text`.

**(2) Streamed items.** `messages.stream` delivers the response over Server-Sent Events (SSE). Iterating the stream itself yields items that each carry a `type`. The stream also exposes helpers, including accumulation and SDK-specific events.

**(3) Text alone.** The `text` helper on a stream yields nothing but text.

**(4) Messages from a tool loop.** The tool runner, reached through `beta`, runs the tool execution loop automatically. It takes instances of `Anthropic::BaseTool` subclasses, each with an `input_schema` and a `call` method, and `each_message` hands over its messages.

The constant held in `opus` could be replaced by the symbol `:"claude-opus-5-6"`, and the role `"user"` by `:user`.